Students in a programming bootcamp keep getting the same reply from the course tutor bot: please send a link. They ask things like "read the README from the anthropics/anthropic-sdk-python repository" and expect the bot to know where that is.

The bot has only the web fetch tool, which retrieves URLs that already appeared in the conversation, and a named document supplies no URL. Enabling web search next to it closes the gap. With both tools in a Messages API request to `claude-opus-5-6`, Claude uses web search to locate the named page and then fetches the result. URLs from web search results are an allowed source for web fetch by default.

In Python, the `tools` argument of `client.messages.create` becomes:

```python
tools=[
    {"type": "web_search_20250305", "name": "web_search", "max_uses": 3},
    {"type": "web_fetch_20250910", "name": "web_fetch", "max_uses": 5},
]
```